The client-intake skill in Anthropic's claude-for-legal legal-clinic plugin requires a provenance tag, a label showing where a citation came from, on every statute, ordinance, regulation, rule or case cited under Legal issues identified and Jurisdictional notes. `[user provided]` applies if the supervisor uploaded the text. `[statute / regulator site]` applies if it was fetched that session from an official source. A research-connector tag such as `[CourtListener]` applies if it came from a tool result in the conversation. Everything else gets the default, `[model knowledge — verify]`. A supervising attorney who cannot verify a cite against a connector uses the tags to know what to check first.